Lifecycle rules on an Enterprise Frontier Safeguards customer-owned Amazon S3 bucket (beta) give two groups of files different lifetimes. Transcripts and Safety Case summaries expire after 28 days, and their earlier versions are deleted 3 days later. Other Safety Case files, your team's responses included, expire after 2,555 days (about 7 years). Each earlier version of those other files is kept for the same number of days after it stops being current.